**After updating Claude Code I get a complaint about `crossSessionInbound`, but I haven't touched that setting in a long while. Why did it never come up before?**

Older builds stayed quiet about it. Before v2.1.248, Claude Code ignored an unrecognized `crossSessionInbound` value and gave no warning, so a typo such as `"reject"` could sit in a settings file unnoticed. From v2.1.248, Claude Code warns that the key must be one of `"accept"`, `"hold"`, or `"refuse"` and shows the value that it received.

Change the key to one of those three values or delete it. If the warning names managed settings, the administrator is the person to ask for the fix.